A provisioning script for a new Claude organization cannot create its own admin access to the Workload Identity Federation (WIF) endpoints of the Admin API. That grant is reserved for a human, who makes it in the Claude Console one time per organization. What the person creates is a federation rule, pointed at a service account that has `admin` as its `organization_role`, with the scope set as `oauth_scope: org:admin`.